Luis runs an agent that compiles local history for a podcast. To shrink its conversation, he planned to paste the last few messages into a bare request reading "summarize this," with no system prompt and no tools.

Server-side compaction in the Claude API is designed for this job and takes fuller input. It is a beta feature that replaces older messages with a summary Claude writes. Luis sends one extra request containing:

- the setting `compaction={"type": "summarize"}`
- the whole conversation
- the same system prompt and tools as the agent's other requests
- the beta header `compact-2026-09-04`

The system prompt and tools are included so Claude knows what the agent is working on. The API answers with one compaction block holding the plain-text summary instead of a normal reply. A summary doesn't always come back, so Luis checks that `stop_reason` is `"compaction"` before using the block.